A Developer API key scoped to the organization brings an extra requirement on the Claude API: the request must identify the workspace it runs in. The identifier is a workspace ID such as `wrkspc_01AbCdEfGhJkLmNpQrStUvWx`. Using Anthropic's client SDK does not remove this step, since the headers it sends automatically are those for authentication, version and content type. Whether the call is direct HTTP or goes through the SDK, you supply the ID yourself in the `anthropic-workspace-id` header.